Connect and setup tokens carry different risks when they leak from an MCP tunnel in Claude Enterprise. Someone who copies a connect token could take requests that were meant for the organization's MCP servers. A setup token gives a different power: until it is revoked, its holder can add a certificate authority (CA) to the tunnel or revoke one. The leak response covers both credentials.